**Q: Ran `/logout` in Claude Code. Got "Your account or API key may still be in the config file. Run claude auth logout." Am I logged out or not?**

The process you ran it in is signed out. What Claude Code couldn't do is confirm that `~/.claude.json` no longer holds your account. There are two possible causes: the save to that file didn't land, or the file couldn't be read back for the check. An API key may also remain there if a Claude Console login created one on Linux or Windows.

The message can follow either `/logout` or `claude auth logout`. In both cases, retry the save from your shell:

```bash
claude auth logout
```